**Q: Two of us are stuck. I host my MCP server at home on a dynamic DNS name, and my coworker uses a hostname from our company's internal DNS. Both fail as claude.ai connectors with "Couldn't reach the MCP server." Coincidence?**

Probably not, as both setups commonly produce an address that isn't routable from the public internet, which is how claude.ai connectors reach a server. Dynamic DNS hostnames often point at a home network sitting behind NAT or carrier-grade NAT. An internal corporate hostname resolves while you're on the VPN but won't resolve to a routable address from outside. Claude checks the hostname from Anthropic's infrastructure and refuses non-routable results before sending a request. Each of you can put the server behind a publicly routable endpoint: a cloud host with a public IP, a public reverse proxy, or a tunnel.